Paused or draft: these are the two starting states given for newly created ad campaigns in one Claude marketplace listing. The draft state applies to LinkedIn Ads. The paused state applies to four platforms, namely ChatGPT Ads, Microsoft Advertising, Meta Ads and Google Ads. The plugin whose listing states these rules is Opus Growth, which manages advertising through chat with AI.